**Briefing for an engineering lead: scope and data handling of Claude's cache diagnostics**

*What it is.* Cache diagnostics is an opt-in feature of the Claude Messages API. A request to `/v1/messages` includes a `diagnostics` object naming the previous response, and the API reports the first place where the two requests differ: the model, the system prompt, the tools or the message history. Developers use it to explain prompt cache misses.

*Where it runs.* No model choice is forced on the team, because every model on the Messages API supports it. The two platforms are the Claude API and Claude Models on Google Cloud (Anthropic managed). Anything built on Managed Agents is outside its reach, as the feature is not available there.

*What Anthropic keeps.* Comparing requests requires remembering something about the earlier one. That something is a fingerprint made up solely of cryptographic hashes and token-count estimates. The text of prompts and the text of Claude's replies are not stored for this feature, and fingerprints serve the comparison and nothing else.

*Eligibility status.*

| Program | Status for `/v1/messages` with `diagnostics` |
| --- | --- |
| Zero data retention (ZDR) | Eligible, qualified |
| HIPAA | Not eligible |

The word "qualified" should be passed along whenever the ZDR status is quoted. The fingerprint is retained briefly so that the next request can be checked against it, and restrictions apply to Covered Models. The lack of stored prompt text does not change the HIPAA row.